**Design note: where content travels in Claude's Office add-ins**

The Claude add-ins for Excel, PowerPoint, Word, and Outlook need network access to specific domains. Which domains belong on the allowlist depends on the setup: 1P means the organization uses the Anthropic API directly, and 3P means it uses a third-party platform.

**General rule.** Prompts and responses go only to the inference provider the organization chose, in every configuration. Traffic to Anthropic domains such as `pivot.claude.ai` covers the add-in's interface, feature configuration, and operational telemetry. It does not carry prompt or response content.

**Two exceptions.** Dictation and PowerPoint icon search each send content through `pivot.claude.ai`. Both share one condition: the user signs in with a Claude account and inference goes to `api.anthropic.com`. Outside that setup, neither feature is available.

| | Dictation | Icon search in Claude for PowerPoint |
| - | - | - |
| Sent to `pivot.claude.ai` | The user's Claude access token and audio, streamed over a WebSocket connection | The search words that Claude writes |
| Passed on to | Anthropic's transcription service | Microsoft's icon service |

For dictation, `pivot.claude.ai` forwards the token and the audio, then returns the transcribed text.

For icon search, the flow starts when Claude searches Microsoft's icon library. The search words can reflect the conversation or the presentation, so they are content rather than telemetry. The request that reaches Microsoft leaves out the user's account and email address.